**Turning `mcp-app.html` into a single bundled file**

To get one HTML file with an MCP App's assets bundled in, Vite needs three settings: the entry page, given as `build.rollupOptions.input: "mcp-app.html"`; the destination, given as `build.outDir: "dist"`; and the plugin call `viteSingleFile()` in the `plugins` array. In a manually set up Model Context Protocol app written in TypeScript, they are passed to `defineConfig` and exported from `vite.config.ts`.

```typescript
import { defineConfig } from "vite";
import { viteSingleFile } from "vite-plugin-singlefile";

export default defineConfig({
  plugins: [viteSingleFile()],
  build: { outDir: "dist", rollupOptions: { input: "mcp-app.html" } },
});
```